Necessary, analytics and marketing are the three categories into which Anthropic sorts the cookies used on its websites, such as anthropic.com and claude.ai. For each category, Anthropic publishes a table giving every cookie's name, purpose, domain, first- or third-party origin and lifespan. These tables may be updated from time to time. Anthropic's Cookie Policy is the separate document that explains how and why the company uses cookies.